A nonprofit's treasurer asks Claude how much program spending grew between two years, using the organization's annual report in PDF form. The growth rate is not printed anywhere in the report; it has to be worked out from other numbers. He needs to know which numbers were used and how they were combined before he presents the result to the board.

CiteLLM, a connector that can be added to Claude from the Claude marketplace, handles this kind of answer specifically. According to CiteLLM, a calculated figure is shown together with its formula, and each input to that formula is highlighted.

For the treasurer, that means two things can be checked separately. He reads the formula to confirm that the arithmetic is what he intended, and he looks at each highlighted input to confirm that the right figures were taken from the report.